**Added the Zoom Android dependencies for the `ZoomVideoSDKDelegate not found` error. What commands now?**

Rebuild the project. Once the Zoom Video SDK Android dependencies are in the host app module (`android/app/build.gradle.kts` or the Gradle Groovy equivalent), the Flutter troubleshooting guide in the Zoom plugin for Claude lists three commands:

```bash
flutter clean
flutter pub get
flutter build apk --debug
```

This rebuild is the second half of the guide's fix for the Android compile error, in which the build fails in generated plugin registration because `us.zoom.sdk.ZoomVideoSDKDelegate` is missing.